Amara runs a weather MCP server purely as a hosted endpoint and is unsure what to write in the metadata file, since she has no package to describe. For a remote-only server in the MCP Registry (in preview), that file, `server.json`, must contain a `remotes` entry and can leave out `packages`:

```json
{
  "$schema": "https://static.modelcontextprotocol.io/schemas/2025-12-11/server.schema.json",
  "name": "io.github.my-username/weather",
  "title": "Weather",
  "description": "A remote MCP server for weather information.",
  "repository": {
    "url": "https://github.com/my-username/mcp-weather-server",
    "source": "github"
  },
  "version": "1.0.0",
  "remotes": [
    {
      "type": "streamable-http",
      "url": "https://weather.example.com/mcp"
    }
  ]
}
```

Here `remotes` holds one item, with the transport `type` set to `streamable-http` and the endpoint in `url`. Amara swaps in her own name, repository and address, and that address has to be publicly accessible.